Before replacing a self-hosted Claude Managed Agents database with a backup, work out which files came into being after that backup. Some belong to sessions created since then and survive only if you copy them: these are the sessions' `/workspace` files. Others were written after the backup and should be downloaded while the new release is still up, because the restore loses them: these are Files API outputs.